Activity recording for a Claude organization begins when the Compliance API is enabled, which is the first step of setting it up. Transcripts of sessions on users' own machines, called local sessions, start being captured through that same action, and this second effect applies to Claude Enterprise organizations.